**Post-incident review: why some Claude API failures came back at once and others took longer**

*Summary.* During a busy afternoon, an order-summary worker written with the Anthropic C# SDK logged failed calls with very different delays. The on-call engineer suspected a bug. The review traced every case to the SDK's default retry behavior.

*Group 1: slow failures with status 429.* The SDK treats 429 Too Many Requests as retryable, along with 408 Request Timeout, 409 Conflict, 5xx server errors, connection errors and timeouts. With default settings it tried each call once and retried twice, three attempts in all. These responses carried a `retry-after` header, and the SDK waits as long as that header says. The worker finally saw `AnthropicApiException`, the type thrown when the API returns an error response.

*Group 2: brief delays during a network outage.* The SDK couldn't reach the API, so no `retry-after` value existed. It used its short exponential backoff between attempts and then threw `AnthropicIOException`, which signals a failure to connect.

*Group 3: an immediate failure with a 5xx status.* The response included `x-should-retry: false`. Whenever this header is present as `true` or `false`, the SDK obeys it in place of the status code, so no retry happened.

*Actions.* The team allowed one more retry:

```csharp
using Anthropic;

AnthropicClient client = new() { MaxRetries = 3 };
```

They also split the logging. `AnthropicApiException` and `AnthropicIOException` now have separate handlers, followed by a last handler for `AnthropicException`, the base class that the SDK's exceptions extend.